A developer whose team works in Microsoft's tooling has read plenty about AI agents but has never built one. She learns best by typing the code herself, and she asks a colleague whether any conference session taught this by practice.

Her colleague points to a Code with Claude session in San Francisco, "Build AI agents using Claude in Microsoft Foundry." It suits the way she learns because it was listed as a hands-on workshop, in which attendees did the work themselves. The listing set out three steps. Participants would first provision Claude in Microsoft Foundry. They would then use Claude Code to connect it to a real MCP (Model Context Protocol) server. Finally, they would build a working agent. The description told attendees, "You'll leave with running code and a cupcake to prove it."